The Verification Portal has two entrances for an Enterprise Frontier Safeguards (beta) application. On Claude Platform, open https://portal.anthropic.com/programs/efs-application, sign in with your Console account (select **Company or organization** if you create one) and pick the organization that applies. On Claude Platform on AWS and Claude Models on Google Cloud (Anthropic managed), sign-in works only from the Console: click **Open Verification Portal** on the Grants or Programs page at https://platform.claude.com/settings/grants, sign in, and click **Apply** on the **Enterprise Frontier Safeguards** card. Either way, **Start application** comes next.